Each round of interleaved thinking on Claude Platform is billed at two stages. Interleaved thinking is Claude's reasoning between tool calls, and one turn can contain several rounds of it. A round is first billed as output. It is then billed as input for the rest of the turn. This matters when estimating the cost of a task with many tool calls, since reasoning from an early step keeps counting as input during the later steps of that turn.